**Creating a new Agent Skill with Claude: seven steps**

The creation process for an Agent Skill uses Claude A, an instance that helps design the instructions, and Claude B, a fresh instance with the Skill loaded. The steps are:

1. Complete a task without a Skill.
2. Identify the reusable pattern.
3. Ask Claude A to create the Skill.
4. Review the result for conciseness.
5. Improve its information architecture.
6. Test it on similar tasks with Claude B.
7. Iterate based on observation.